When only some of a Claude Console organization's workspaces belong in a token report, their IDs decide what is included. An admin looks those IDs up in the Claude Console or calls the List Workspaces endpoint. Every ID is then passed separately to `/v1/organizations/usage_report/messages`, the usage endpoint of Claude Platform's legacy Usage and Cost API:

```text
workspace_ids[]=wrkspc_01JwQvzr7rXLA5AGx3HKfFUJ&workspace_ids[]=wrkspc_01XYZ789ABC123DEF456MNO
```

The query parameter that carries each ID is `workspace_ids[]`.